**Isn't picking a self-hosted setup for Claude Managed Agents just "polling vs. webhooks"?**

That's half of it. A deployment pattern for self-hosted workers (beta) combines two decisions:

1. **How work gets claimed.** Either a long-running process polls the queue continuously (always-on), or a handler starts polling when `session.status_run_started` fires (webhook-triggered).
2. **Where each session runs.** Either the claiming worker runs the tool calls itself in a shared working directory (in process), or a poller launches a fresh sandbox for each session (sandbox per session).

Your worker type narrows the combinations. The SDK workers for Python, TypeScript, and Go handle always-on polling, webhook triggering, and sandbox per session. The `ant` CLI worker handles always-on polling and sandbox per session, but not webhook triggering.